**Comparison: what Claude and Google Cloud each contributed to Zapia**

BrainLogic built Zapia, its messaging-based AI shopping assistant for Latin American consumers, on Claude running on Google Cloud. According to Anthropic's case study, the company chose the pair for complementary reasons.

| | Claude | Google Cloud |
|---|---|---|
| Reason for the choice | Multilingual support and advanced reasoning | Scalability, flexibility and reliability |
| Need it addressed | Localization | Developing and scaling the platform |
| Specifics cited | Understanding of Latin American cultures, dialects and commerce norms | Cloud Run, Cloud Firestore, integrated observability and monitoring tools |

**The model.** Localization, meaning conversation adapted to a user's country and region, was a crucial requirement. The case study says other large language models could hold general conversations but lacked Claude's nuanced grasp of the region. BrainLogic CTO Nicolás Loeff, speaking of Claude without naming a version, put it this way: "Claude understands the particularities of each region and speaks differently to a user in Uruguay versus Colombia."

Adding the model took little time. Juan Olloniego, BrainLogic's Head of Engineering, described the integration as quick, needing minimal prompt engineering and yielding high-quality outputs. "It took us a couple of days plus testing," he said. "So it worked out of the box."

**The cloud.** As usage scaled rapidly, the observability and monitoring tools helped a lean engineering team maintain high performance.

**The combination.** Olloniego also pointed to a benefit of hosting the model on that platform: having Claude on Google Cloud, he said, makes calling other APIs and services faster.